**Worked example: Matching pay questions to Justworks tools in Claude**

An HR admin has connected a Justworks account to Claude through the Justworks Official MCP Server. The server's listing says it is built for HR professionals, who can ask questions in plain language, run reports and pull team data within Claude. The listing names its tools without describing them, so this example pairs each question with the tools whose names fit the subject.

**Question 1: "Who is on our roster?"** The member tools apply here. `list_members` fits the roster and `get_member_by_id` fits one person. Related names are `list_custom_field_values_by_member_id`, `invite_member` and `list_health_enrollments`.

**Question 2: "Which payrolls have we had, and what paystubs belong to one of them?"** Payroll history corresponds to `list_payrolls`. For a chosen payroll, `list_paystubs_by_payroll_id` covers its paystubs and `list_fees_by_payroll_id` covers its fees. A single paystub corresponds to `get_paystub_by_id`, the fourth payroll tool.

**Question 3: "What deductions exist, and of what types?"** Two tools carry the matching names, `list_deductions` and `list_deduction_types`.

**Question 4: "Can a deduction be added, changed or cancelled?"** The server has one tool for each of these verbs: `create_deductions`, `update_deductions` and `cancel_deductions`. Together with the two list tools from the previous question, they make up the five deduction tools.